**SharedArrayBuffer and HD video in the Zoom Video SDK for Web**

SharedArrayBuffer is required for HD video, meaning 720p or 1080p, in the Zoom Video SDK for Web. The Zoom plugin's video-sdk/web skill notes that it needs COOP/COEP headers set on the server. An app can check whether HD video is supported by calling a method on the stream object, which becomes available once the session is joined:

```js
stream.isSupportHDVideo()
```